A small bakery signs up for a menu-writing app and agrees to pay for its own Claude usage, though the owner's Claude account belongs to no Claude Platform organization. The app's developer wonders whether to turn such customers away. Linked billing (beta, part of Claude Platform OAuth) handles this case on the approval page by offering **Set up Claude Platform**. That option opens the Claude Console, where the owner creates an organization, and afterward it returns to the approval. One gap remains for the developer to plan for: requests billed to the new organization get the `user_profile_not_billable` error until it has billing set up. When the menu app sees `user_profile_not_billable` for a customer in this position, it can ask the owner to set up billing for the organization.